A dental-supply distributor's spending dashboard assumes that every row of Claude costs names a project. It crashes on rows that don't, and the developer wants to know where such rows come from before patching the parser.

They are a normal part of Claude usage and cost reports by project (beta, header `analytics-usage-cost-2026-08-24`). Usage in some sessions can have no project assigned when it occurs. Two examples are a Cowork session started on claude.ai and a chat in Chat and Cowork unified, which brings Cowork's features into claude.ai chat. Usage from before a session was added to a project can be unassigned as well.

The dashboard should accept rows with no project when it requests `group_by[]=claude_project_id` and show them as an unassigned bucket. That usage stays there, unless it's from before December 15, 2026 (UTC), in which case it can be listed under a project.